**Masking in `modernize-verify`**

Masking, in the Code Modernization plugin's `/code-modernization:modernize-verify` command, hides part of an output when legacy and new results are compared. Claude is told to mask only what legitimately varies and to say why, and one regex is preferred over a list of byte ranges. Text that a runtime generates, such as an exception message, is not product output, so Claude prints only its class or masks it. Any other difference is a finding: Claude reports it and never hand-edits an output.